The advisor in a Claude Managed Agents session is exempt from async tools, the feature that lets an agent keep working during tool calls, on two counts. First, the session's `async_tools` setting does not apply to the advisor's thread, even though it applies to the primary thread, subagents and workflow-run threads. Second, when the API verifies that models support async tools, it does not examine the advisor's model.